A gym owner named Devon has always assumed television ads were out of reach. He pictures large sums of money and weeks of emails before anything airs, and he asks a friend whether that is still how it works.

His friend points him to Vibe.co, a self-serve streaming TV platform listed on the Claude marketplace. Vibe.co's own listing makes this claim: "TV advertising used to take a big budget and weeks of back-and-forth. With Vibe.co and Claude, it takes a conversation." The claim rests on what the connection does. Once Devon connects Vibe.co to Claude, he can plan, launch and optimize streaming TV campaigns by talking to Claude, in the listing's words "the same way you'd ask a colleague for help." He can ask questions about results or describe a campaign he wants drafted.